Zoom's classic `phone:master` OAuth scope reaches call content and call records in sub accounts' Zoom Phone data. Recording APIs include Download a phone recording, Get recording by call ID and Delete a call recording. Voicemail APIs include Download a phone voicemail, Get account voicemails and Delete a voicemail. The scope also covers Get user's call logs, Delete a user's call history and Get User AI Call Summary Detail, according to `classic-scopes.md` in the Zoom plugin of Anthropic's knowledge-work-plugins repository.